**Retrieve remote session messages (Compliance API)**

Retrieve remote session messages returns the transcript of one remote session, meaning a Cowork session run in an Anthropic-managed cloud environment, from Anthropic's Compliance API:

```
GET /v1/compliance/apps/sessions/remote/{claude_remote_session_id}/messages
```

The transcript holds user prompts, assistant responses, and tool calls and results. Thinking blocks and images are not included. Some notes for the assistant that Claude's apps add to a user's message, without showing them to the user, are withheld: such a `text` block comes back empty with `added_as_context: true`. Other added text is returned in full.